Vaadin Skills, a plugin in the Claude marketplace for Vaadin 25 applications, lists five skills. They are `aura-theme`, `vaadin-browserless-testing`, `vaadin-form-layout`, `vaadin-frontend-design` and `vaadin-usage-review`. Four of the names begin with the prefix `vaadin-`, while `aura-theme`, the skill for Vaadin Aura theme CSS configurations, is the exception.